To get a two-sheet metrics workbook from Claude, name each sheet and list what belongs on it. In the Claude Cookbook's financial applications notebook (October 15, 2025), a "YoY Comparison" sheet calculates percentage changes and highlights improvements, while a "Quarterly KPIs" sheet holds the data table plus the additions below. This sheet-by-sheet prompt goes to Anthropic's Excel Skill, `xlsx`.

```text
Add:
- Quarter-over-quarter growth calculations
- Average and total rows
- Conditional formatting for trends
- Line chart showing revenue trend
- Column chart showing customer count
```